**Two kinds of shape to control in a travel assistant**

A trip-planning assistant has two needs. Claude's final itinerary must arrive in a fixed shape that the app can render as cards. Along the way, Claude calls the developer's `search_flights` tool, and its arguments have to fit what the flight backend expects.

Claude API structured outputs consist of two features, and each covers one of these needs:

- **JSON outputs**, set with `output_config.format` on the Messages API request, control the format of Claude's response. The itinerary schema goes here.
- **Strict tool use**, set with `strict: true` on a tool, holds that tool's inputs to its schema.

The flight tool is declared like this:

```json
{
  "name": "search_flights",
  "description": "Call this when the user asks for flights to a city",
  "strict": true,
  "input_schema": {
    "type": "object",
    "properties": {"destination": {"type": "string"}},
    "required": ["destination"],
    "additionalProperties": false
  }
}
```